Whenever a new engineer joins, Hannah sends a chat message with the team's Claude Code review instructions and asks them to save a copy locally. Half the team now has an old version, and the newest hire has none at all.

Project skills in Claude Code solve this distribution problem. A skill is a folder with a `SKILL.md` file of instructions that Claude uses for a specific task. Project skills are placed in `.claude/skills` inside the repository's root directory and get committed to version control together with the code. Anyone who clones the repo receives them automatically, and the whole team shares them. Hannah adds the review instructions as a skill in that directory and commits it. The next engineer gets the skill by cloning the repository, with no chat message needed.